**Briefing: the Zoom plugin's development environment guide**

*What it is.* "Testing & Development Environment" is a guide within the Zoom plugin, a Claude plugin in the partner-built folder of Anthropic's knowledge-work-plugins GitHub repository. Its overview names development app credentials separate from production, test accounts, local webhook testing tools and SDK sandbox modes. The plugin skills it lists as needed are general, for app configuration, and webhooks, for webhook testing.

*For ISV partners.* A Zoom ISV partner can contact the Zoom partnership team to request a Zoom Developer Sandbox. According to the guide, that sandbox is an isolated test environment with multiple test users.

*Tunnels for local webhooks.* Three tools are listed for exposing a local webhook server, with ngrok as the recommended one. After `npm install -g ngrok`, the developer starts the server (for example `node server.js` on port 3000), runs `ngrok http 3000` in another terminal, and enters the forwarded HTTPS address plus `/webhook` as the webhook URL in Zoom Marketplace. The second option is Cloudflare Tunnel:

```bash
brew install cloudflare/cloudflare/cloudflared
LOCAL_WEBHOOK_BASE_URL="http://YOUR_DEV_HOST:3000"
cloudflared tunnel --url "$LOCAL_WEBHOOK_BASE_URL"
```

The third is localtunnel, installed by `npm install -g localtunnel` and run as `lt --port 3000`.

*Video SDK Web debugging.* In the guide's example, `ZoomVideo.createClient()` returns a client that is initialized through `client.init('en-US', 'CDN', {...})`. The options object sets `enforceMultipleVideos`, `stayAwake`, `patchJsMedia` and `leaveOnPageUnload` to `true`. A call to `ZoomVideo.setLogLevel('debug')` afterwards turns on debug mode.